A logistics firm built a tariff-lookup assistant that has Claude read long government webpages. The prototype used the newest version of the page-reading tool, and the team now plans to move it to Microsoft Foundry.

Before moving, they should check where the Foundry deployment is hosted, because that decides which versions of the web fetch tool work. Deployments hosted on Azure support only the basic version, `web_fetch_20250910`. It has no dynamic filtering (Claude running code to trim fetched content before it enters context), no response inclusion and no cache bypass. Deployments hosted on Anthropic support all versions, including the latest, `web_fetch_20260318`.

If the firm picks an Azure-hosted deployment, its tool entry has to name the basic version:

```json
{"type": "web_fetch_20250910", "name": "web_fetch"}
```

If trimming those long pages matters, an Anthropic-hosted deployment with a Claude 4.6 or later model allows dynamic filtering.